# Cancel, stop, archive and delete in the Claude API beta compared

The Claude API beta reference uses four different verbs for winding something down, and each attaches to particular resources.

| Resource | Action | Endpoint |
|---|---|---|
| Message Batch | Cancel | `POST /v1/messages/batches/{message_batch_id}/cancel` |
| Work item | Stop | `POST /v1/environments/{environment_id}/work/{work_id}/stop` |
| Environment | Archive | `POST /v1/environments/{environment_id}/archive` |
| Environment | Delete | `DELETE /v1/environments/{environment_id}` |
| Agent | Archive | `POST /v1/agents/{agent_id}/archive` |

**Cancel** applies to a Message Batch, which is a batch of Message creation requests, and is available any time before processing ends. The batch moves into a `canceling` state once cancellation is initiated, and the system may finish in-progress, non-interruptible requests before the cancellation is finalized.

**Stop** applies to a work item in an environment. The call initiates a shutdown, which is either graceful or forced.

**Archive and delete** are both offered for environments. An archived environment cannot be used to create new sessions. Deleting an environment by ID returns a confirmation of the deletion.

**Archive for agents** is one of six agent endpoints. The other five create an agent (`POST /v1/agents`), list agents (`GET /v1/agents`), get one (`GET /v1/agents/{agent_id}`), update one (`POST /v1/agents/{agent_id}`) and list agent versions (`GET /v1/agents/{agent_id}/versions`).

Cancel, stop and archive are each a `POST` to a sub-path named for the action, whereas deletion uses the `DELETE` method on the environment's own path.